Dmitri, a QA engineer, is splitting a pipeline into two helpers. One runs the test suite and explains failures. The other rewrites source files but should not execute anything.

The Claude Agent SDK handles this with two subagents, which are separate agent instances that each have a `tools` list. Two common combinations match his jobs:

| Use case | Tools | Ability |
| :- | :- | :- |
| Test execution | `Bash`, `Read`, `Grep` | Runs commands and analyzes output |
| Code modification | `Read`, `Edit`, `Write`, `Grep`, `Glob` | Full read/write access without command execution |

The test runner needs `Bash` to launch the suite. The code editor has `Edit` and `Write` but no `Bash`, so it changes files without running commands. If Dmitri enables `memory` on the test runner, it also gains Read, Write, and Edit.